Rafael consults for two clients and has signed in separately for each on the same laptop. Before starting Claude Code on a project, he wants to say plainly which saved sign-in it should use.

The Claude Code environment variable `ANTHROPIC_PROFILE` names the Anthropic profile to authenticate with. Such a profile can be one created by `ant auth login`, or one created by signing in to a Console account without an API key. Rafael keeps one terminal per client, and in each he sets the profile name before launching. In Windows CMD that looks like this, with `client-a` standing in for his profile's name:

```batch
set ANTHROPIC_PROFILE=client-a
claude
```

The value lasts for that terminal session, so the other client's window can name a different profile.